Send, a plugin in the Claude marketplace that publishes HTML created in Claude as a sharable link, advertises several publishing features. According to its listing, it offers direct upload hosting on the user's own domain, custom HTML templates, and the ability to create from mobile. The listing also says that the user is notified in Gmail when the published web site is opened.